Committing a skill to your codebase is one of two ways to deliver it to an agent in Claude Managed Agents; the other is the agent's `skills` array. For the codebase route, the session must run in a cloud sandbox, since a self-hosted sandbox has no support for the resource that mounts repositories. When the session starts, the repository's root `.claude/skills` directory is scanned and its skills are offered to the agent. The mount that triggers this scan is the `github_repository` resource.